Smartsheet is a work management platform used by more than 120,000 organizations, including over 85% of the Fortune 500. In early 2026 the company deployed Claude across three surfaces. Customers received a conversational AI layer, the engineering team received Claude Code, and every employee received Claude Enterprise. The claude.com case study on Smartsheet describes all three deployments.